Customization posture settings in Claude Enterprise, the ones that decide who may create, share, and scale skills, plugins, and projects, are mostly freely reversible. A change applies from that point on, with no undo work. Loosening is free: members simply gain room to build and share. Tightening calls for deliberate care, because turning off "Public projects" changes projects that already exist, whereas a stricter Publishing setting leaves what is already published in place.